**Q: Teamwork Graph CLI is set up. Sample prompts?**

The Claude marketplace listing for Atlassian Teamwork Graph CLI suggests five to try in Claude Code once you have run `/twg-setup`:

- "Draft a Jira issue from this PR and link it to the epic"
- "What are my open Jira issues?"
- "Summarize the work I did this week"
- "Find the Confluence page related to this feature"
- "Create a Bitbucket PR for my current branch"

Two of them involve Jira, one Confluence and one Bitbucket, and the weekly summary names no particular product. All five are written as plain natural-language requests, which is how the plugin is meant to be used from a coding session.